**The sample async loop covers your own tools only**

The sample Python async tool loop for the Claude Messages API declares one custom tool, `run_tests`, and the wait tool. It has no handling for server tools, the MCP connector or programmatic tool calling. An application that uses async tools together with any of those three has to add the extra cases that apply to requests with server tools. One situation that needs such handling is a last response that contains a server tool call or an MCP connector call with no result.